Noor's property-listing server returns pictures from its tools: photos, floor plans, sometimes an SVG diagram. Her TypeScript client forwards tool results to Claude, and she needs to know which picture formats can be passed along.

The Anthropic Messages API accepts four image media types: `image/jpeg`, `image/png`, `image/gif` and `image/webp`. SVG is not among them. The TypeScript version of the Model Context Protocol (MCP) "Build an MCP client" tutorial records the list in a set:

```typescript
import Anthropic from "@anthropic-ai/sdk";

type ImageMediaType = Anthropic.Base64ImageSource["media_type"];
const SUPPORTED_IMAGE_TYPES = new Set<string>([
  "image/jpeg",
  "image/png",
  "image/gif",
  "image/webp",
] satisfies ImageMediaType[]);
```

The `satisfies` clause checks the four strings against the Anthropic SDK type `Anthropic.Base64ImageSource["media_type"]`. When the tutorial converts tool results, a kind of content that the model cannot take becomes a placeholder instead of vanishing, so the model knows something was there.